A CTO had shelved a legacy rewrite as too large to begin and wanted to hear from someone who had attempted one with AI help. David Gross, Head of Options Technology at the trading firm Optiver, spoke about his firm's migration of a large options trading system from C to C++, roughly 10 million line changes. "Claude Code made this migration possible," Gross said in Anthropic's case study on Optiver. He added: "We would simply never have started such a massive project without it. To this day, this remains by far the largest codebase transformation we've undertaken." By Gross's account, Claude Code was the reason the project was started at all. The case study says Optiver now has a repeatable way to modernize its other large codebases.